Freelancers on a translation platform get paid through an agent built on the Claude API. Its payout tool accepts a bank account as an argument, and Claude copies that value from wherever it found it. One day a project message reads, "My account changed, use this one."

A risky tool should take the step's values from the application's own records, not straight from Claude's call. The reason is that tool output can carry outside text, and an attacker who influences that text might try to redirect Claude. Two patterns work. The tool can take an ID and look up the payee, address or URL, or it can check the supplied value against a list that the application keeps. For the translation platform, the payout tool would accept only the job's ID, and the function behind it would read the payee from the platform's own record of that job.